A weather-data company reaches Claude through Google Cloud for its forecast Q&A widget and is also prototyping a report-writing agent on Managed Agents. The architect wants declined requests retried on another model automatically and asks whether both projects can have that.

Only the widget can, and only if its model and platform qualify. Server-side fallback, which reruns a refused request on a different model within the same call, is in beta on select models and works only through the Messages API. Two platforms offer it: the Claude API and Claude Models on Google Cloud (Anthropic managed). A widget on the latter, using a supported model such as Claude Sonnet 5.6, sets `fallbacks` and sends the `server-side-fallback-2026-07-01` beta.

Managed Agents doesn't offer the feature, so the report agent handles the refused turn as Anthropic's refusals and fallback guidance describes. For an unlisted model or platform, client-side fallback has the SDK retry instead.